**Effort defaults to `high` everywhere, right? I never set it.**

Only on Claude Fable 5.2, among these four models. The effort parameter steers how much a model thinks under adaptive thinking, and its default on the Claude API varies:

| Model | Default effort |
| :-- | :-- |
| Claude Fable 5.2 | `high` |
| Claude Opus 5.6 | `medium` |
| Claude Sonnet 5.6 | `medium` |
| Claude Haiku 5.5 | `medium` |

So your requests to Claude Haiku 5.5, Claude Sonnet 5.6, or Claude Opus 5.6 have been running at `medium`. Not every model accepts the setting: when a model is listed with no default effort value, it doesn't support the effort parameter at all.